**Agent, environment, session: which gets created first?** Claude Managed Agents, C#.

The session comes last, because it refers to the other two by ID. All three calls are beta methods under `client.Beta`. `Environments.Create` returns an object with an `ID`, `Agents.Create` does too, and `Sessions.Create` takes both values:

```csharp
var environment = await client.Beta.Environments.Create(new()
{
    Name = "my-dev-env",
    Config = new BetaCloudConfigParams { Networking = new BetaLimitedNetworkParams() },
});
var agent = await client.Beta.Agents.Create(new()
{
    Name = "Coding Assistant",
    Model = new BetaManagedAgentsModelConfigParams { ID = "claude-opus-5-6" },
    System = "You are a helpful coding assistant.",
});
var session = await client.Beta.Sessions.Create(new()
{
    Agent = agent.ID,
    EnvironmentID = environment.ID,
});
```

The property names differ: the agent's ID goes in `Agent`, and the environment's ID goes in `EnvironmentID`. Agents persist, so in an application the first two calls belong in setup, with their IDs stored.